**Q: Where's the tuning advice for the newest Claude models?**

On Anthropic's "Prompting best practices" page:

```
https://platform.claude.com/docs/en/build-with-claude/prompt-engineering/claude-prompting-best-practices
```

That page holds model-specific tuning guidance for Claude's latest models. It is also the living reference for Claude prompting techniques as a whole, including clarity, examples, XML structuring, role prompting, thinking, and prompt chaining, and Anthropic recommends it as the place to start. If you have also worked through Anthropic's interactive GitHub prompting tutorial, keep in mind that it was written for Claude 3 models; wherever the tutorial and "Prompting best practices" differ, go with "Prompting best practices".